**Briefing for new administrators of Claude for Government**

*What the product is.* Claude for Government is Anthropic's FedRAMP High offering. It runs in the Claude Desktop app.

*What users get.* Web search, skills and connectors are included. Connectors are admin-managed, and Microsoft 365 is one of them. Claude Code, Anthropic's coding tool, is now part of the Claude for Government Desktop app, and both its sign-in and its inference run through the FedRAMP High boundary.

*A name that has changed.* Claude Cowork is now just Claude. Anthropic's stated reason is that users don't have to choose where to get work done. The update is available in Claude for Government.

*What users will not find.* Anthropic says the product is not at full feature parity with Claude Enterprise. It offers no web-based experience and no mobile access, to take the two examples Anthropic gives.

*What administrators control.* Claude for Government has an admin portal of its own, which provides:

- SSO (single sign-on)
- SCIM
- seat tiers
- spend caps
- an audit log

Model access is also an administrator's decision, made for each user. New Claude models typically reach the Claude for Government application shortly after their commercial release, and Anthropic keeps the current list on a page titled "Model availability in Claude for Government." Claude in Amazon Bedrock in AWS GovCloud works differently, because AWS authorizes each model there separately.